**I'm typing a helper that takes a Claude response in Python. Should I annotate `response.content` as `str`?**

That annotation would be wrong. In the Anthropic Python SDK, the `content` on a response from `client.messages.create` is a list of content block objects. `TextBlock`, `ThinkingBlock` and `ToolUseBlock` are among the kinds that can appear, so your helper shouldn't assume that every item is text. Look at a block's `.type` before touching its `.text`. A helper that gathers just the text could be written this way:

```python
def text_parts(response):
    return [block.text for block in response.content if block.type == "text"]
```

Blocks of any other type are skipped by the condition.